**Removing a vault through the Claude API**

A developer who wants to get rid of a vault sends an HTTP `DELETE` request whose path ends in that vault's ID:

```
DELETE /v1/vaults/{vault_id}
```

This operation is in the beta part of the Claude API, and example calls send the `anthropic-beta` header with the value `managed-agents-2026-04-01`. The method and the path together say what to do and which vault to do it to. The endpoint that handles the request is named Delete a Vault.